Lena works in human resources, and her company has standardized on a chatbot from a vendor other than Anthropic. She found an Anthropic course that looked useful, then wondered whether the lessons would be wasted on someone who uses a different assistant all day.

She can take Claude Academy's course "AI Fluency: Framework & Foundations" with the tool she already has. The examples feature Claude, Anthropic's AI assistant, but learners are welcome to do the exercises with any language model or AI chatbot they prefer. The reason is that the principles and skills in the course apply across different AI systems. What Lena does need is access to some language model, since practice runs throughout the course. If she wants to try Claude as well, a free account is available at claude.ai.